Reimbursing delivery drivers for fuel means summing trips and applying a per-zone rule. To get both a right figure and tidy JSON, a courier firm's developer plans to ask Claude Sonnet 5.5 twice: once to reach the answer, and again to put it into JSON.

That split does work. In testing on Claude Sonnet 5.5, one request for the answer and another for the JSON led to high answer accuracy and high JSON compliance. It also came at very high cost and latency.

A single Claude API request is worth trying first. Use structured outputs where available, so that the response text is JSON matching the schema. Choose adaptive thinking, so the model can reason before replying. Then either end the system prompt with `Think the problem through before you answer.` or set effort, the control for how much the model thinks, to `xhigh`, which uses more output tokens than `high`.